**Q: Got a 400 with `bundle_on_call` when creating a Claude Tag credential. Is the Bundle just busy? Should I retry later?**

The code doesn't describe a busy Bundle. In the beta Claude Tag API, the Create Bundle Credential endpoint (`POST /v1/organizations/claude_tag/bundles/{bundle_id}/credentials`) returns `bundle_on_call` with HTTP status 400 when the Bundle is managed in claude.ai and can't be changed through the API. The Bundle is the object named by `bundle_id` (an identifier starting with `capp_`), and adding a credential, a secret for an outside service, is a change to it. Because the cause is where the Bundle is managed, go to claude.ai rather than resending the call. You will find the code in `error.details.error_code` in the response body.